An engineer who inherited a property management company's maintenance-request agents has to restore a database backup on Kubernetes. The restore commands for self-hosted Claude Managed Agents use the placeholders `<database>` and `<role>`, and he doesn't know either name.

Both come from the connection string in the server values file. He looks at `migrate.database.url` first. If that isn't set, he uses `database.url`.

The string needs adjusting before he passes it to `pg_restore`:

* He leaves out any password, because the command prompts for it.
* He points any certificate path at a copy of the certificate on the machine where he runs the command.
* He changes the database name to `<database>_restored`, the second database that receives the backup.

The role from the string becomes the owner of the second database:

```sql
CREATE DATABASE <database>_restored OWNER <role>;
```